**Finance wants to know why we dropped the long-lived cache option after adopting Claude Mythos 5.2. What do I tell them?**

Point them to the price ratios. With prompt caching on Claude Fable 5.2, Claude Fable 5.1, Claude Mythos 5.2 and Claude Mythos 5.1, a cache read costs 0.025x the base input price. Hits are nearly free, and a miss is very expensive by comparison. The 1-hour TTL (time to live) protects against misses, but its writes cost 2x. A keep-alive gives that protection for less: remain on the default 5-minute TTL and re-send the previous request with `max_tokens: 0` shortly before expiry, paying only for a read. For gaps of 5-60 minutes this usually wins, unless pauses regularly approach an hour.